An admin at a property-management firm messages the developer: "I see the old entry in the list. Can I kill it now?" The firm's maintenance-request assistant uses a Claude Enterprise MCP tunnel with a server certificate that the firm supplied, and the move to a new certificate authority (CA) is almost finished.

The answer is "after the test." The developer first confirms that each install serves the certificate from the new CA. Next comes a test of the tunnel with a tool call. If it passes, the developer gives the recorded old fingerprint to an Owner (Owner or Primary Owner), who revokes the matching CA under **Certificates** on the tunnel's page in claude.ai. Without a passing test, the old CA stays, since revoking it makes requests fail at once on any install that still uses it.